Keeping Reply.io records current and answering the inbox can both be done from Claude. A user can add a contact or company, update an existing one, enroll it in a sequence, or mark it as replied or opted out. Inbox threads can be read and answered as well. The Claude marketplace plugin behind these tasks is Reply.io MCP for Claude, or Reply MCP.